To get code in front of her agent, the developer of a greenhouse irrigation controller writes a `git clone` command, token included, into the first chat message of every run.

Claude Managed Agents (beta, header `managed-agents-2026-04-01`) has a dedicated place for this. A `github_repository` entry in the session's `resources` list mounts the repository into the session sandbox. With an agent and an environment already created, the Python call is:

```python
session = client.beta.sessions.create(
    agent=agent.id,
    environment_id=environment.id,
    resources=[
        {
            "type": "github_repository",
            "url": "https://github.com/org/repo",
            "mount_path": "/workspace/repo",
            "authorization_token": "ghp_your_github_token",
        },
    ],
)
```

The code lands in `/workspace/repo`. The `authorization_token` serves two purposes, cloning the repository and pushing to it, and API responses never echo it back. She should supply a fine-grained personal access token with the minimum required permissions.